A developer working in Claude Code wants a mockup of a settings screen and wonders whether she has to open a different tool first. She does not. Anthropic's Claude changelog entry of December 14, 2026 says that Claude Design now works inside Claude, and it names three places to start a design: any chat, Claude Code, and the Artifacts page. She can therefore begin the mockup from Claude Code, where she already is. A teammate who prefers chatting could begin in any Claude chat, and another could start from the Artifacts page. New designs open on a full canvas.